A fantasy-football analytics site runs Claude Sonnet 5.6 in Microsoft Foundry on a deployment that is Hosted on Azure. The team now wants the Files API, which Foundry supports only for deployments Hosted on Anthropic, the option where inference runs on Anthropic infrastructure. Claude Sonnet 5.6 is offered under both hosting options.

Switching hosting options takes three steps, in either direction:

1. Create a new deployment of the model's other hosting version, here Hosted on Anthropic. It can live in the same Foundry resource or in a new one.
2. Change the application so that the `model` parameter carries the new deployment's name.
3. Once traffic has moved over, delete the old deployment.

If the team puts the new deployment in a new resource, the application's endpoint and credentials must also be updated. In the same resource, both stay as they are.